A veterinary supply company has an agent build a monthly stock forecast, and the developer is listing the job states the back end must handle once a draft has been reviewed.

In Claude Managed Agents (beta header `managed-agents-2026-04-01`), that job is an outcome: a task plus a rubric, scored by a separate grader after each iteration. Every grading pass closes with a `span.outcome_evaluation_end` event, and its `result` field determines what follows. There are five values:

- `satisfied`: the outcome is finished and the session goes `idle`.
- `needs_revision`: the agent begins another iteration.
- `max_iterations_reached`: grading stops, one last revision may happen, then the session goes `idle`.
- `failed`: the rubric fundamentally mismatches the task, and the session goes `idle`.
- `interrupted`: a `user.interrupt` arrived while the outcome was active. An interrupt sent while the session is paused at its budget is accepted and ignored.